Mei manages capacity for a customer support platform. She knows which tier her team asks for in its Messages API calls, but her dashboard can't show which tier handled the traffic.

The OpenTelemetry span that the Claude API and the Anthropic SDK emit for a Messages request, `anthropic.messages.create`, keeps the two values apart:

| Attribute | Meaning |
| --- | --- |
| `anthropic.request.service_tier` | The request's `service_tier` |
| `anthropic.response.service_tier` | The tier that served the request, from the response's `usage.service_tier` |

For what actually happened, Mei charts `anthropic.response.service_tier`. For what was asked, she charts `anthropic.request.service_tier`, and she allows for gaps: that attribute is absent whenever the request doesn't set `service_tier`. It is also absent on the span that the API emits for a request in a Message Batch.